**Q: What's included in the CMO Studio plugin, and what does it connect to?**

The Claude marketplace listing for CMO Studio shows two included items with similar names. The first is a connector named Cmo Studio, which connects to `studio.cmopartners.co`. The second is a component named `cmo-studio`, whose description says to use it when the user wants to put an app, website or bot online or asks where to host it. The plugin as a whole, according to its listing, is for putting apps online from Claude Code, Cursor or any AI agent, with hosting, Postgres databases, file storage and transactional email in one place.